**"Don't ask again" for git worktrees outside `.claude/worktrees/`**

The "don't ask again" option belongs to the terminal prompt that Claude Code shows for entering a git worktree located outside `.claude/worktrees/`. It was added in Claude Code 2.1.361 on January 6, 2027. The release described it for the terminal prompt and for worktrees outside that directory.